**I've got an existing Descope authorization schema and need to add a few relations and permissions. Will the Descope plugin for Claude edit it, or just write new ones?**

Editing is covered. The `descope-fga-schema` skill in the Descope plugin can author, edit or apply a Descope FGA schema, which is the authorization schema written in the ReBAC/ABAC DSL. Its description in the Claude marketplace says to use it whenever someone asks to create a new FGA schema, modify an existing one, or add types, relations, permissions or conditions. Adding relations and permissions to a schema you already have is one of those named requests.